**Q: Marketplace listed in the repo's `extraKnownMarketplaces`. Works on my laptop, missing in a Claude Code cloud session. Why?**

That is expected in an Anthropic-hosted cloud session. The `extraKnownMarketplaces` setting declares which plugin marketplaces should exist. When the list comes from a repository, Claude Code adds those marketplaces only through the workspace trust dialog, the prompt where you confirm that you trust a folder. An Anthropic-hosted cloud session never displays that dialog, so the step can't happen there and the marketplaces that the repository lists aren't added. Your laptop session can show the dialog, which accounts for the difference you're seeing.